**`ant apply` arguments, flags and authentication in the Linear quickstart**

`ant apply` has a few usage rules in the Linear × Claude Managed Agents quickstart. Name the directories, such as `agents environments`, rather than passing `.`. The `--yes` flag skips the confirmation prompt, and the quickstart's CLAUDE.md tells Claude to pass it because Claude has no terminal for that prompt. The `--dry-run` flag shows the plan first. For authentication the command needs `ant auth login` or an exported `ANTHROPIC_API_KEY`; it does not read `.env`.

```bash
ant auth login
ant apply --yes agents environments
```